A print shop lets Claude drive its layout software on screen, and the Python setup code states the monitor size and a beta flag. This is the computer use call that it made on Claude Opus 5:

```python
client.beta.messages.create(
    model="claude-opus-5",
    max_tokens=4096,
    betas=["computer-use-2025-11-24"],
    tools=[
        {
            "type": "computer_20251124",
            "name": "computer",
            "display_width_px": 1024,
            "display_height_px": 768,
        }
    ],
    messages=[{"role": "user", "content": "Open the poster template."}],
)
```

Claude Opus 5.6 returns a 400 error for that tool version and expects the `computer_toolset_20260801` toolset. On the Claude API, the earlier version's beta header goes away, and the toolset entry carries neither a `name` nor display dimensions. The call also moves from `client.beta.messages.create` to `client.messages.create`:

```python
client.messages.create(
    model="claude-opus-5-6",
    max_tokens=4096,
    tools=[{"type": "computer_toolset_20260801"}],
    messages=[{"role": "user", "content": "Open the poster template."}],
)
```

The declaration is only the first step. The shop's agent loop, the code that executes Claude's actions and returns results, needs updating for the toolset as well.